**Q: I was going to report the cost numbers from our Claude Code telemetry as our actual bill. Those figures are exact, aren't they?**

They are not. The troubleshooting guide in the anthropics/claude-code-monitoring-guide repository addresses cost metrics that don't match expected values with a note: "Cost metrics are approximations." For official billing, the guide sends you to a different place depending on which kind of user you are. Anthropic API users check the Anthropic Console. AWS users check AWS Cost Explorer. Google Cloud users check GCP Billing. The guide files this note under "Incorrect Cost Calculations", among its common metric collection issues.